**`CLAUDE_CODE_DISABLE_PROXY_SCHEME_REPAIR` in Claude Code**

`CLAUDE_CODE_DISABLE_PROXY_SCHEME_REPAIR` governs how Claude Code reacts to a proxy address written as a plain `host:port` in `HTTPS_PROXY` or `https_proxy`. With the variable at `1`, Claude Code stops at startup on such a value, and it does so even when it starts with no terminal. Project settings and local settings can't supply this variable, since Claude Code ignores it in both. It is available in Claude Code v2.1.327 or later.

```bash
export CLAUDE_CODE_DISABLE_PROXY_SCHEME_REPAIR=1
claude
```